Last Tuesday a workspace administrator changed where model requests run by default. Kenji, who maintains a long-running research agent, assumed sessions started on Monday would keep the old geography until they ended.

That assumption fails when the agent has no pin. In Claude Managed Agents (beta header `managed-agents-2026-04-01`), an agent that omits `inference_geo` from its `model` config has each model request resolved to the workspace's `default_inference_geo` at the moment that request is served. A later change to the default reaches sessions that are already running.

To make the geography independent of the default, Kenji sets the field, which fixes the pin on the agent:

```python
model={"id": "claude-sonnet-5-5", "inference_geo": "us"}
```

The accepted values are `"global"` and `"us"`, and the chosen one must be allowed by the workspace.